Workspace IDs for Claude Models on Google Cloud (Anthropic managed) start with `wrkspc_`, as in `wrkspc_01AbCdEf23GhIj`. API calls need one along with the project ID. To look yours up, open the Claude Console and go to **Settings > Workspaces**. Of the three predefined IAM roles, only `roles/claude.admin` opens the Claude Console. If you can't open it, have someone who can send you the ID.